Tomás, a training coordinator, asked Claude to read him two lessons from Claude Academy, Anthropic's free learning site. The first arrived complete, but the second was just a summary, some objectives, and an outline. He suspects something broke.

This is how `get_content`, a tool of the Claude Academy connector, is designed to work. It reads a single item given its Academy path or URL. Lessons, tutorials, and use cases are returned in full. A course is returned as its summary, objectives, and ordered lesson list, which suits a prompt such as "What does the Claude Code 101 course cover? Show me its lesson list."

The exception covers quizzes and members-only lessons: for those, the connector carries the summary, objectives, and outline but no text. Tomás's second lesson is one of these, so he should follow the link and open it on academy.claude.com.